"String Contains → Natural Language" is a pattern in the plugin-dev toolkit's hook migration guide (anthropics/claude-plugins-official) for converting Claude Code command hooks, which run scripts, into prompt hooks, which an LLM evaluates. It takes a bash substring test that ends in `exit 2` and replaces it with a sentence describing what to look for.

Before:

```bash
if [[ "$command" == *"sudo"* ]]; then
  echo "Privilege escalation" >&2
  exit 2
fi
```

After:

```
"Check for privilege escalation (sudo, su, etc)"
```